**Statuses 429 and 529: two kinds of retry**

HTTP 429 and HTTP 529 are the two Claude Managed Agents (beta) statuses that come with retry guidance, and the guidance differs. A 429 carries `rate_limit_error`, meaning too many requests were sent, and the rate limit headers supply the retry timing. A 529 carries `overloaded_error`, meaning the service is temporarily overloaded, and the request should be retried with backoff.